**Q: Good news, bad news: the `data/` folder for our Claude Enterprise MCP tunnel on Docker Compose is completely gone, but we have a current backup. Is copying it back all there is to it?**

A: Copying it back is the first of three steps.

1. Restore `data/` with the same owner and mode that it had.
2. Update the server certificate, because the one in the backup can be expired. If you use your own server certificate, copy the current one in. Otherwise, an added host copies the certificate from the first host, and the first host runs the renewal command.
3. Create both containers again.

This path is for a current backup; without one, you rebuild `data/` instead. On a research preview tunnel, these steps apply only on release 3.0.0 or later.